The trace URL `https://platform.claude.com/workspaces/default/agents/sessions/{session.id}` is where the trace of a Claude Managed Agents session can be viewed. The final path segment is the session's ID. The segment `default` is correct when the API key is in the Default workspace; for a key in any other workspace, it is replaced with that workspace's ID. In Python, with `session` returned by `client.beta.sessions.create`:

```python
print(f"Trace: https://platform.claude.com/workspaces/default/agents/sessions/{session.id}")
```